The "Assignment Architecture" exercise in Claude Academy's Teaching AI Fluency course begins with the rubric the educator has already created and the competencies it emphasizes. The educator then discusses with the AI which type of assignment or component would best allow students to demonstrate those competencies, and explores how the assignment fits within the broader structure of the course.